Anyone who can run `docker inspect` or `docker exec` can read an encryption key handed to a container as an environment variable. For MCP Inspector v2, the developer tool for Model Context Protocol servers, this means `-e MCP_INSPECTOR_SECRET_KEY=…` exposes the key that protects its stored secrets. To avoid that exposure in Docker, deliver the key as a file through a Docker or Compose secret and point the Inspector at it with `MCP_INSPECTOR_SECRET_KEY_FILE`.